**Code review: the embedding step in the Claude and MongoDB RAG notebook**

An embedding is a list of numbers that represents a text so that similar texts can be found by vector search. The Claude Cookbook notebook on building a retrieval-augmented generation (RAG) system with Claude and MongoDB (March 2024, Python on Google Colab) produces its embeddings with VoyageAI. Here `combined_df` is the pandas DataFrame of tech news articles.

```python
max_documents = 500
if len(combined_df) > max_documents:
    combined_df = combined_df[:max_documents]

import voyageai

vo = voyageai.Client(api_key=userdata.get("VOYAGE_API_KEY"))

def get_embedding(text: str) -> list[float]:
    if not text.strip():
        print("Attempted to get embedding for empty text.")
        return []
    embedding = vo.embed(text, model="voyage-large-2", input_type="document")
    return embedding.embeddings[0]

combined_df["embedding"] = combined_df["description"].apply(get_embedding)
```

**The slice comes first.** Trimming to 500 rows happens before any embedding call. The cap exists because of the rate limit on the VoyageAI API, and the condition leaves smaller DataFrames untouched.

**The client reads its key from a secret.** `voyageai.Client` receives the value stored as `VOYAGE_API_KEY` in Colab secrets, so no key appears in the notebook.

**Blank text never reaches the API.** When `text.strip()` is empty, the function prints its message and returns `[]`. A row with an empty or whitespace-only description therefore ends up with an empty list in place of a vector.

**The call names a model and an input type.** `vo.embed` is given `model="voyage-large-2"` and `input_type="document"`. The function returns the first item of `embedding.embeddings`, not the whole response object.

**Only one field is embedded.** The final line applies the function to the `description` column, and each resulting vector is written to a new column called `embedding`.